Eight times as much code per quarter, on average, compared with 2021-2025: that was the output of Anthropic's engineers as of September 2026. Of that code, 80% was written by Claude, which also had a large part in pull request (PR) review and approval. These numbers come from Sachin Malhotra, who gave them in his September 14, 2026 article "Agentic coding is straining CI. Here's how we scaled test impact analysis at Anthropic."